Locating the standard and retrieving its sub-skills are the two lookups that an English Language Arts lesson draws from the Learning Commons Knowledge Graph, and each has one tool: `find_standard_statement` for the former and `find_learning_components_from_standard` for the latter. That pair is the full list of available ELA tools given by `k12-lesson-plan-creation`, the lesson-planning skill in Anthropic's k12-teacher-skills repository.